**If I put Claude Cowork in "Act without asking" mode, I assume it never stops to check with me, even for deleting something. Correct?**

No. According to Anthropic's Claude Cowork product guide, Claude Cowork still asks for confirmation before sensitive actions even when you are in "Act without asking" mode. The examples the guide gives are downloads, deletions, and sharing changes, so a deletion is one of the cases where it does check with you. You are also not locked into one choice. The permissions model in Claude Cowork can be adjusted for each chat or in your settings, and the guide recommends reviewing it the first time you open Claude Cowork.